**Which role or permissions does the bucket call for?**

On Azure Blob Storage the answer is the Storage Blob Data Contributor role, and on Google Cloud Storage it's the Storage Object User role. Amazon S3 takes a set of permissions: getting, putting, deleting, and listing objects, plus aborting multipart uploads. These grants apply to the bucket that stores files for the preview Files API on a Kubernetes deployment of self-hosted Claude Managed Agents, and they go to the server's workload identity.